Priya volunteers as the webmaster for a community choir. On Sunday evenings she does the chores on its WordPress site: seeing that it is in good shape, looking over installed plugins, tidying the member accounts and dealing with comments. She would like to ask Claude for this help in ordinary language.

The part of the Wordpress MCP plugin meant for such chores is wp-admin. The plugin is listed in the Claude marketplace, and wp-admin handles WordPress site administration through the MCP Adapter. Its listing says to use it when the user asks to "check site status", "manage users", "update settings", "check plugins", "review site health" or "manage comments".

Priya's Sunday list falls within those phrases. After choosing "Add to Claude" on the plugin's listing, she can word her requests the same way, for example asking to review site health.